**How does `--worktree "#42"` behave on self-managed GitLab or GitHub Enterprise?**

Our `origin` is an internal server, neither github.com nor gitlab.com. When I start a Claude Code worktree from a change number, how does it know whether to look for a pull request or a merge request?

For GitHub Enterprise, self-managed GitLab, and every other host outside those two domains, Claude Code goes by what you passed to `--worktree`:

- A pull request URL makes it use the `pull/` path.
- A merge request URL makes it use `merge-requests/`.
- A `#` number makes it use whichever of the two exists.

If both exist and point at different commits, you get a `Cannot use PR/MR #<number>` message. Follow what that message tells you to do.